**Bug retrospective: a Go dashboard that mislabeled Claude code execution runs**

*Symptom.* An internal dashboard built on the Anthropic Go SDK showed some successful code execution runs as errors and omitted others entirely.

*Cause.* The handler looked only for `anthropic.BashCodeExecutionToolResultBlock`, and a later patch that added the second block type reused the bash success string. Code execution output can arrive as either that block or `anthropic.CodeExecutionToolResultBlock`, and each names success differently in `b.Content.Type`: `"bash_code_execution_result"` for the first, `"code_execution_result"` for the second. The second block also has an encrypted form that the patch treated as a failure.

*Fix.* The type switch over `response.Content` now has a case per block:

```go
for _, block := range response.Content {
    switch b := block.AsAny().(type) {
    case anthropic.ServerToolUseBlock:
        fmt.Println("call:", b.Name, b.JSON.Input.Raw())
    case anthropic.BashCodeExecutionToolResultBlock:
        if b.Content.Type == "bash_code_execution_result" {
            fmt.Println(b.Content.Stdout, b.Content.ReturnCode)
        } else {
            fmt.Println("failed:", b.Content.ErrorCode)
        }
    case anthropic.CodeExecutionToolResultBlock:
        switch b.Content.Type {
        case "code_execution_result":
            fmt.Println(b.Content.Stdout, b.Content.ReturnCode)
        case "encrypted_code_execution_result":
            fmt.Println(b.Content.ReturnCode, b.Content.Stderr)
        default:
            fmt.Println("failed:", b.Content.ErrorCode)
        }
    }
}
```

*What each branch shows.* The `ServerToolUseBlock` case records the server tool call by name with its raw input. Both readable success branches take output from `Stdout` and the exit code from `ReturnCode`. An `"encrypted_code_execution_result"` has no readable stdout, so that branch prints the exit code and stderr only; its generated files remain listed in `b.Content.Content`. `ErrorCode` is consulted solely for the remaining types: anything other than the bash success string on the bash block, and anything outside the two named strings on the other block.